**How connection tests and recovery checks identify themselves to an Inference hooks server**

An administrator's connection test and an automatic circuit-breaker recovery check both arrive at the AI security server, the verdict endpoint for Claude Enterprise Inference hooks, with a label that differs from the product names `claude-ai`, `claude-code`, and `cowork`. That label is `config-test`, and it appears in `source.application`. Avoid modeling this field as a closed enum: it is an open string that may gain values, and an unrecognized one is never grounds for rejecting the request.